**Questions and answers: beta requests and responses in the Anthropic C# SDK**

*Which parameters class does a beta request use?*

It uses `MessageCreateParams` from `Anthropic.Models.Beta.Messages`, written without a prefix. In package version 13.1.0 the same is true of `MessageCountTokensParams`, `Speed`, `Display` and `Effort`, and of helper unions such as `Tool` and `ContentBlock`.

*What turns on compaction?*

Compaction on the Claude API is in beta and takes two settings on those parameters: the flag `"compact-2026-01-12"` and a compaction edit.

```csharp
using Anthropic.Models.Beta.Messages;

BetaMessage resp = await client.Beta.Messages.Create(new MessageCreateParams
{
    Model = "claude-opus-5-6",
    MaxTokens = 16000,
    Betas = ["compact-2026-01-12"],
    ContextManagement = new BetaContextManagementConfig
    {
        Edits = [new BetaCompact20260112Edit()],
    },
    Messages = messages,   // existing conversation
});
```

*Where is the number of cleared tokens?*

Searching `resp.Content` will not find it. Test the nullable field with `if (resp.ContextManagement is { } ctx)`, iterate `ctx.AppliedEdits`, and read `edit.ClearedInputTokens` on each applied edit.

*Which block kinds can be picked from the response?*

`BetaContentBlock` has a `TryPick*` method for each of 18 variants. Alphabetically they are `AdvisorToolResult`, `BashCodeExecutionToolResult`, `CodeExecutionToolResult`, `Compaction`, `ContainerUpload`, `Fallback`, `McpToolListing`, `McpToolResult`, `McpToolUse`, `RedactedThinking`, `ServerToolUse`, `Text`, `TextEditorCodeExecutionToolResult`, `Thinking`, `ToolSearchToolResult`, `ToolUse`, `WebFetchToolResult` and `WebSearchToolResult`.

*How are tool arguments read?*

Once `block.TryPickToolUse(out BetaToolUseBlock? tu)` succeeds, `tu.Input` is an `IReadOnlyDictionary<string, JsonElement>` keyed by argument name. An integer is extracted with `tu.Input["a"].GetInt32()` and a string with `tu.Input["name"].GetString()!`.